**Q: What's the `history.md` file that appears in each new regulatory-legal matter folder?**

It is the matter's event log, seeded by the matter-workspace skill of the regulatory-legal plugin in the anthropics/claude-for-legal repository. The log is append-only, and the most recent entry sits at the top. Its first entry is a dated "Matter opened" record noting that intake was completed, giving the slug (the matter's short name) and stating that the status is active. That entry also has room for any initial context worth preserving beyond `matter.md`, the matter's main description file. The seed begins like this:

```markdown
# History: [Client] — [short description]

Append-only event log. Most recent at top.

---

## [YYYY-MM-DD] — Matter opened

Intake completed. Slug: `[slug]`. Status: active.
```